**Steps of agent-driven development in Anthropic's 2026 Agentic Coding Trends Report, with timings?**

The report calls this the agentic software development lifecycle (SDLC) and gives it eight stages. First, intent is expressed, which takes minutes. Second, the agent understands it, in seconds. Third, the agent implements, in minutes. Fourth, the agent tests and writes documentation, also in minutes. The fifth stage is human review, which runs from minutes to hours. Sixth comes deploy and ship, in minutes. The last two stages have no fixed duration: monitoring and observability is continuous, and learn and iterate is ongoing. Anthropic puts the full agentic cycle at hours to days.